**Q: I figure the lower I set the clear_tool_uses trigger, the more I save. Any downside?**

There is one when prompt caching is on. Each clear made by context editing on the Claude API (beta `context-management-2025-06-27`) invalidates the prompt cache from the edited point forward. A low trigger makes clears frequent, and each one costs you cached content that then has to be written again. Set the token threshold high enough that clears stay infrequent. The Claude Cookbook's cost optimization notebook (August 9, 2026) used a 150K-token trigger. On the turn where a large ledger was cleared, the request read 0 tokens from cache and wrote 14,797, whereas the turn before had read 149,642.